**Release checklist for an agent that sends thinking blocks back to Claude**

Run through this list before shipping a Claude API harness on a model with preserved thinking, such as Sonnet 5.5+ or Claude Haiku 5.5. On these models the API checks each replayed `thinking` block against the `system` prompt, the `tools` and the messages that preceded it, and a difference is a prefix mismatch.

- [ ] **`prefix_mismatch_behavior` has an explicit value.** A blank field inherits a default that changes with the model and the surface, and it can leave the check recorded but not applied.
- [ ] **Every traffic class has a multi-turn capture in CI.** One capture per class is enough. A product with interactive chat and background jobs needs two.
- [ ] **The CI replay uses `"error"`.** A newly introduced prefix edit then fails the build instead of reaching users.
- [ ] **Behavior-affecting fixes have an eval, safety fixes aside.** If none exists, build the minimal one:
  - a frozen set of 20-30 real conversations taken from the capture;
  - one judgment per conversation, using the cheapest option for the workload among golden outputs, a short rubric and an automated checker;
  - a runner that replays a single configuration and shows pass rate next to break share, the share of conversations that lost thinking to an edit;
  - three arms, approved together as one budget.
- [ ] **The audit result is written down, even when it is empty.** If the captured slice replayed thinking on most turns and no block was dropped, write "no changes recommended". That outcome counts as success.